The workspace for ZDR-ineligible end customers (your own customers who don't qualify for zero data retention) has 30-day retention turned on, which affects protected health information (PHI). If your Business Associate Agreement (BAA) covers PHI only when you use ZDR, don't send PHI through it or through any other Claude workspace with 30-day retention. To use PHI with a model that requires 30-day retention, ask your Anthropic account team about a separate HIPAA-ready organization, and send no PHI until they confirm that it's ready.